**`for await` on a failing stream (Anthropic TypeScript SDK)**

A `for await` loop over a stream in the Anthropic TypeScript SDK has a defined order when the stream fails. It yields the events that arrived before the failure, and only then throws the error. The loop body therefore sees every event that was received up to that point, and a surrounding `try`/`catch` receives the error afterward.

```ts
import Anthropic from '@anthropic-ai/sdk';

const anthropic = new Anthropic();

const stream = anthropic.messages.stream({
  model: 'claude-sonnet-5-6',
  max_tokens: 1024,
  messages: [{ role: 'user', content: 'Describe a lighthouse.' }],
});

try {
  for await (const event of stream) {
    console.log(event);
  }
} catch (error) {
  console.error(error);
}
```